A cancer researcher notices that her new dataset lists different genes from the atlas her labeling model was trained on. Some atlas genes are absent from her samples, and she asks whether the mismatch matters.

It does. The scANVI label transfer guide in the scvi-tools skill, part of the bio-research plugin in Anthropic's knowledge-work-plugins repository, marks the point "CRITICAL: Use same genes as reference". Her data, the query, is subset to the reference gene list `adata_ref.var_names`. Reference genes missing from the query are added with zero expression and reordered to match the reference; the guide builds the zero matrix and leaves the concatenation as a comment. Counts are stored in `layers["counts"]`.

```python
adata_query = adata_query[:, adata_ref.var_names].copy()

missing_genes = set(adata_ref.var_names) - set(adata_query.var_names)
if missing_genes:
    from scipy.sparse import csr_matrix
    zero_matrix = csr_matrix((adata_query.n_obs, len(missing_genes)))
    # ... concat and reorder to match reference

adata_query.layers["counts"] = adata_query.X.copy()
```